I've just connected Vibe.co to Claude and I'm staring at an empty chat box. What sort of reporting question is it meant for?

Ordinary questions about how your streaming TV campaigns are performing. Vibe.co's Claude marketplace listing offers three samples. One looks back over a week and asks for a cause: "How did my campaigns do last week, and what's driving my CPA?" (CPA is cost per acquisition.) A second compares performers: "Which channels and creatives are bringing in the most purchases?" The third finds idle campaigns: "Which campaigns haven't spent in the last 7 days?" Any of the three works as a first prompt.